**AWS stack and Google Cloud stack: where does the key get checked?**

*Anthropic Terraform provider. One config targets Claude Platform on AWS, one targets Claude Models on Google Cloud (Anthropic managed). Differences when attaching a workspace encryption key?*

On Claude Platform on AWS, the work happens in your configuration. Declare the `anthropic_external_key` resource and set `external_key_id` on an `anthropic_workspace`. The act of attaching checks the key.

On Claude Models on Google Cloud (Anthropic managed), Terraform handles only the first part. Apply the `anthropic_external_key` resource, and then open the Claude Console to verify the key and attach it there.

Both platforms require you to grant Anthropic access to the key beforehand, and on both the result is final: an attached key can't be detached or replaced.